A Delete project call in the Compliance API gives no assurance about chats opened from Cowork sessions. The warning applies to Claude Enterprise projects in claude.ai's new projects experience (`is_coordinated: true`). If the project's owner opened a chat from a Cowork session and the delete removes that session, the chat can stop taking messages. Do not rely on the chat remaining after the call. The delete response does not name such a chat, so the owner's chats belong in the export taken beforehand.